**Briefing: Claude Code's Code Review reaches general availability**

On October 15, 2026, Anthropic announced that Code Review, a Claude Code feature that reviews pull requests (PRs) for bugs, had left research preview. It became generally available to organizations on Claude Team and Claude Enterprise plans.

*Why Anthropic changed it.* Anthropic framed the release around a mismatch: coding agents keep increasing the pace at which teams write code, while the review bottleneck has not eased. The company named three aims for the general availability version. It said it had made Code Review faster, better at finding the bugs that matter, and easier to tune to each repository.

*The speed figure.* According to Anthropic, most reviews at general availability finished about 3x faster than they had during the research preview. A review that took roughly 20 minutes in the preview came down to 6-10 minutes. The claim covers most reviews, not every review.

*The credit offer.* Alongside the launch, Anthropic said that eligible Claude Enterprise organizations could claim at least $10,000 in Code Review credits. Three conditions came with the offer:

- The credits had to be claimed by January 15, 2027.
- The credits expire 30 days after they are claimed.
- Terms apply.

The feature and the offer have different audiences. Code Review itself became available to both Team and Enterprise organizations, whereas the credits were announced for eligible Enterprise organizations.